A university network engineer is writing a tool to maintain the list of campus places registered in Zoom Phone for emergency calls. One building has been renamed, one was demolished and one has just opened. She wants to know which path holds these records.

In the Zoom Phone API, emergency service locations are managed under `/phone/locations`. The Phone reference file of the partner-built Zoom plugin in anthropics/knowledge-work-plugins, which mirrors Zoom's API Hub OpenAPI document, gives these methods, paths and operation IDs:

```
GET    /phone/locations                listLocations
POST   /phone/locations                addLocation
GET    /phone/locations/{locationId}   getLocation
PATCH  /phone/locations/{locationId}   updateLocation
DELETE /phone/locations/{locationId}   deleteLocation
```

She uses `addLocation` for the new building, `updateLocation` for the renamed one and `deleteLocation` for the demolished one. `listLocations` shows the whole set, and `getLocation` returns the details of one location. The word "emergency" does not appear in these paths.